Leads from Yelp, Angi, Thumbtack, CallRail and Facebook Lead Ads can be handled by a Claude plugin made for home service companies. The same plugin reaches JobNimbus, ServiceM8, Workiz, CompanyCam and QuickBooks Online by way of Zapier, in addition to the three tools that its description names first, which are Jobber, Housecall Pro and ServiceTitan. In the Claude marketplace it appears as Zapier for Home Services.